Message threads in Anthropic's Messages API is used under the usual pricing and limits. Anthropic states that standard Claude token rates and existing rate limits apply. The feature, announced in public beta on November 2, 2026, lets an agent send its conversation once and then send only what is new on each later turn.